According to the `/kb-article` skill in Anthropic's customer-support plugin (knowledge-work-plugins repository), a new knowledge base article should be created, rather than an old one updated, in four cases. A new feature or product area needs documentation. A resolved ticket reveals a gap, because no article exists for the topic. The existing article covers too many topics and should be split. A different audience needs the same information explained differently.